**Worked Example: Three Faults in One Agent Battle Session**

Suppose a participant in Agent Battle, the workshop in anthropics/cwc-workshops where a Claude Managed Agents agent drives a local Minecraft bot, runs into three problems. Each time they invoke `/cwc-fix`, the command in `agent-battle/.claude/commands/cwc-fix.md` described as "Figure out why the Agent Battle stack isn't working and fix it". It covers infrastructure only, so the participant's `AGENT` config stays as written.

*The viewer at `:8088/view` shows only blue.* The command attributes this to a y<0 bug in prismarine-viewer. The prescribed steps are `(cd bot && node patch-viewer.cjs) && ./setup.sh --restart` and then a hard browser refresh (Cmd-Shift-R or Ctrl-Shift-R).

*`my_agent.py` reports "no tools".* Editing the agent is not the answer, because the command forbids touching `AGENT["system"]` or other participant-edited config on the basis that the problem is infrastructure. The listed cause is a stale `.agent_cache.json` that points at a dead agent, and an endless hang at "looking for existing agent" has the same cause. The fix is `rm -f .agent_cache.json` and another attempt.

*The bot answers locally, yet the relay status shows `"connected":false`.* This means the bot's outbound WebSocket to the event server has dropped. The `[relay]` lines in `/tmp/mc-bot.log` read `reconnecting in Ns`, so the bot is retrying, and `curl $EVENT_URL/api/config` shows the event server is up. The instruction is to wait around 30 seconds and use `./setup.sh --restart` if the link stays down.

One rule holds through all three repairs: Claude must never echo the participant's `ANTHROPIC_API_KEY` value into the chat.